`/api/copilotkit` is the path that the Vite dev proxy forwards to the server on :8787 in the copilot-kit-ag-ui finance assistant quickstart, part of anthropics/claude-quickstarts. Because of that forwarding, a chat error shown in the browser while the web server is healthy should be investigated in the logs of the server on :8787.